**Evaluating Claude Managed Agents against our homegrown agent loop. What does a session handle for me out of the box?**

Each Managed Agents session, meaning a running agent instance inside an environment, comes with three built-in features:

- **Context compaction.** As the conversation approaches the maximum context, the API condenses the session history automatically so that the interaction can continue.
- **Prompt caching.** Tokens that repeat from the session's history are cached, which lowers both processing time and cost. The price of a cache read differs by model, so no single figure applies to all of them.
- **Extended thinking.** It is on by default. The stream reports its progress through `agent.thinking` events, which carry no thinking content.